Wen maintains a terminal widget that watches for `TodoWrite` calls from an agent running Claude Sonnet 4.6 through the TypeScript Agent SDK. The widget shows nothing, yet her logs are full of calls named `TaskCreate` and `TaskUpdate`.

Claude Code offers one style of task tracking at a time. Wherever task-tracking tools are available, it provides the four Task tools: `TaskCreate`, `TaskGet`, `TaskUpdate` and `TaskList`. To receive `TodoWrite` in their place, Wen sets:

```bash
CLAUDE_CODE_ENABLE_TASKS=0
```

Her other option is to update the widget to read the Task tools.

The setting chooses between the two styles where the tools are available. From Claude Code v2.1.268 (SDK v0.3.268), they are available by default only on Claude Opus 4.7, Claude Sonnet 4.6, Claude Haiku 4.5 and earlier models, and other models require opting in.